Whether an organization can retrieve a plugin marketplace through the Claude API depends on what kind of organization it is. It has to be a Claude Enterprise organization, and HIPAA readiness must not be enabled for it. Organizations on Claude Platform (Claude Console) have no access. These availability rules cover the whole Plugins API, and therefore the Get Plugin Marketplace endpoint at `GET /v1/organizations/plugin_marketplaces/{marketplace_id}`.